**Sequence of a spreadsheet import with tres-wallets-upload**

This timeline follows a batch of on-chain wallets from a spreadsheet into Tres Finance, using the tres-wallets-upload skill from the TRES Finance plugin for Claude Code.

**Wallet type (Step 0).** Through the `ask_user_input_v0` tool, Claude poses a single-select question, "What would you like to add to Tres?" One answer covers on-chain wallets (Ethereum, Solana, Bitcoin, etc.) and goes to Step OC-1. The other covers exchange accounts (Binance, Coinbase, Kraken, etc.) and goes to Step EX-1. A spreadsheet of blockchain addresses takes the first branch.

**Input collection (Step OC-2, Option A).** Claude is told to open the CSV or Excel file from `/mnt/user-data/uploads/` using pandas or openpyxl. It looks for `name`, for `address` or its alias `identifier`, and for `network` or its alias `platform`; `tags` and `description` may be left out. Letter case in headers does not matter and spaces are stripped. The rows become a list of wallet dicts.

**Platform filtering (Step OC-3).** The valid `ParentPlatform` enum values are narrowed to on-chain ones by removing a local heuristic list of exchanges, custodians and banks, including KRAKEN, COINBASE, BINANCE_EXCHANGE, ANCHORAGE, BITGO, FIREBLOCKS and CHASE. A platform missing from that list is handled as an on-chain wallet and needs a standard blockchain address. For supported exchanges, the authoritative list is the live one fetched in Step EX-1.

**Remaining stages.** Validation follows, then a preview in an editable HTML table. Exchange credential collection belongs only to exchange accounts, so an on-chain batch does not include it. After the user confirms, the wallets are created in a batch via the TRES MCP API.